# Troubleshooting: a workspace role change returns 400 or 403

**Applies to:** Update Workspace Member, the beta organization endpoint of the Claude API that gives a User a different role in a Workspace. The call is POST `/v1/organizations/workspaces/{workspace_id}/members/{user_id}` on `https://api.anthropic.com`.

**Symptom:** The request comes back with an error status instead of 200.

**Where to look:** Open the response body and read `error.details.error_code`. That nested field is where Update Workspace Member puts its specific error codes. Two codes are listed for this endpoint:

| HTTP status | `error.details.error_code` |
|---|---|
| 400 | `workspace_member_limit_exceeded` |
| 403 | `sandbox_egress_restricted` |

**If the status is 400:** Check whether the field holds `workspace_member_limit_exceeded`. A match confirms that you have hit that specific error.

**If the status is 403:** Check the same field for `sandbox_egress_restricted`, the code that accompanies HTTP 403 on this endpoint.

**If neither code is present:** Every method in the Claude API can also return the general HTTP errors, and Update Workspace Member is no exception. The two codes in the table are therefore not a complete list of the ways in which the call can fail. Treat a failure without one of those codes as a separate case rather than assigning it a code from its status number.

**When you record the failure:** Save the HTTP status together with the value of `error.details.error_code`, so that whoever investigates later can tell the two endpoint-specific errors apart from the general ones.